**People keep calling Claude Code an "agentic harness." What does that mean? I thought Claude Code was the model.**

Claude Code and the model are separate things. The agentic loop, the cycle in which Claude gathers context, takes action and verifies results, is powered by two components: models that reason and tools that act. Claude Code is the layer wrapped around the model. It has two jobs there: providing the tools, and managing the context that the model sees.

"Agentic harness" is the name for that surrounding layer. The reasoning comes from the model, and the harness is what supplies it with tools to act and with context to reason about.